To keep Claude from running `curl` or `wget` in Claude Code, a user lists them in `permissions.deny`. Because such a rule is matched against the command as written, blocking network access regardless of command text calls for sandbox network isolation. Without any rule, Manual mode prompts for these commands by default and lets the user approve once or add an allow rule such as `Bash(curl *)`; this is network command approval. Most tools that make network requests likewise require approval by default in that permission mode.